On Claude Platform on AWS, a Workspace's `external_key_id` for an AWS KMS key is the key's ARN. Two conditions apply to the organization's own key, as documented for the Anthropic Terraform provider's `anthropic_beta_workspace` data source. It must be a single-Region key in the same Region as the Workspace. If it is outside the Workspace's AWS account, it can be attached only by updating an active Workspace.